At a mid-sized agency, Lena has been publishing her JavaScript MCP server to the company's self-hosted package mirror. Now she wants it discoverable by outsiders and plans to point a public listing at that mirror's address.

That plan won't work yet. For npm packages, the MCP Registry, which is in preview, currently supports only the npm public registry at `https://registry.npmjs.org`. Lena needs to publish the package there first. Then, in the `server.json` file that describes her server to the MCP Registry, she marks the package entry as npm:

```json
{
  "registryType": "npm",
  "identifier": "@username/email-integration-mcp",
  "version": "1.0.0",
  "transport": {
    "type": "stdio"
  }
}
```

The value `"npm"` in `registryType` is what identifies the entry as an npm package, and `identifier` holds the package's name on npm.